# The containerized OpenShell gateway in the openshell-policy quickstart

The openshell-policy directory (`managed-agents/self-hosted-sandboxes/openshell-policy`) in Anthropic's claude-quickstarts repository is a reference implementation. It runs the tools of Claude Managed Agents sessions in NVIDIA OpenShell sandboxes and holds each sandbox's network policy under a signed ceiling. The usual starting point is to run the sibling `../openshell` demo first. Some machines cannot run OpenShell's host binaries, macOS with endpoint protection being one example, so an appendix to the README offers a Docker route that replaces that step. The machine then needs Docker, `jq`, Python and the `ant` CLI, and nothing from OpenShell.

In this arrangement the OpenShell gateway is itself a container. It sits on Docker Desktop's host network, which is the network of Docker Desktop's Linux VM. That is where OpenShell's per-sandbox supervisors dial the gateway, and mutual TLS (mTLS) is required.

Nothing on the Mac itself can reach the VM's network, so tools that would otherwise run on the host are moved into a second container, called the ops container, which runs beside the gateway. It holds the OpenShell CLI, the prover (`openshell-prover`, the solver that checks a policy against its ceiling), `ant` and agentpolicy, the quickstart's own policy tooling. The wrapper `scripts/ops <command>` runs any command inside it, and the repository is mounted there at its own path. A status check, for instance, looks like this:

```sh
scripts/ops openshell status   # "Connected", "Authenticated (mTLS transport)"
```

The ops container runs as root, and the setting `protect_signers: true` refuses that. It is intended for a laptop and not for production.